**Q: What layers does a video frame pass through in a WPF app built on the Zoom Video SDK?**

There are four in the WPF architecture that the Zoom plugin's UI Integration Guide for Zoom Video SDK Windows lays out. The plugin is in Anthropic's knowledge-work-plugins repository. From the SDK up to the window:

1. **Native C++ SDK** (`videosdk.dll`) issues callbacks carrying `YUVRawDataI420`, the raw YUV video frame type.
2. **C++/CLI wrapper** (`ZoomSDKManager`) converts YUV to RGB and uses `gcroot<T^>`, through which a native handler stores a reference to a managed object.
3. **C# Interop** (`ZoomSDKInterop`) converts each `Bitmap` to a `BitmapSource`, the image type WPF displays.
4. **C# WPF** (`MainWindow`) works with the `BitmapSource` and uses the `Dispatcher` for UI threading.

Communication runs in both directions between neighboring layers.